A developer asked to automate spend limits for a Claude Enterprise organization starts by contacting the primary owner, because that person generates the needed credential in claude.ai and selects its scopes. Once the developer has it, raw cURL calls carry two headers: `anthropic-version`, plus `x-api-key` holding the credential's value. That credential is called an Enterprise Admin API key, and the Spend Limits API endpoints require one.